Closing the window doesn't always end an app built from a Claude artifact. If it has a Windows system tray icon or a macOS menu bar item, it goes on running. Windows users shut it down with "Exit" in the tray icon's menu. Mac users either press Cmd+Q while the app is active or quit it from the Dock. This applies to artifacts installed through Claude Desktop's Install as app, which is in beta.